An engineering manager notices that two of his developers get far more out of Claude Code than the rest, and he wonders what they do differently.

Anthropic's answer shapes its "Claude Code: Advanced" workshop, which goes deep on the two things that Anthropic says separate casual users from power users. The first is engineering the context that Claude works with. The second is agent orchestration, which Anthropic frames as "multiplying yourself" and which includes subagents, parallel sessions, and agents that finish long-running work unattended, or in Anthropic's words "while you're in a meeting."

The workshop assumes daily use of Claude Code, so the manager can send the developers who meet that bar to the 90-minute, hands-on session to study those two areas.